**Is it true the CoCounsel Legal connector for Claude could be pulled without warning?**

Yes. The Thomson Reuters CoCounsel Legal connector is offered as a pilot, and its Claude marketplace listing states that it "may be modified, suspended, or withdrawn at any time, in whole or in part, without notice." That wording covers three kinds of action: modification, suspension, and withdrawal. Each can apply to the entire connector or to only a part of it, and each can happen with no advance notice to the people using it. A team that plans to work with CoCounsel Legal inside Claude should treat the connector's availability and its current form as subject to change under those pilot terms.